The `retrieve` method under `client.models` in the Anthropic Python SDK takes a model ID and returns that one model's metadata from the Claude Models API. Two of the returned attributes identify the model: `id` holds the model ID and `display_name` holds the friendly name. With `client` as a Python SDK client:

```python
m = client.models.retrieve("claude-opus-4-8")
m.id            # "claude-opus-4-8"
m.display_name  # "Claude Opus 4.8"
```